**Questions admins ask when scripting Claude Enterprise spend limits**

These answers cover the Spend Limits API, which needs an Enterprise Admin API key and is not offered to Claude Console organizations. An increase request is the record created when a member asks for more usage in claude.ai.

*How do I see only the requests that await a decision?*
Filter by status. In the Python SDK:

```python
import anthropic

client = anthropic.Anthropic()

waiting = client.beta.organization.spend_limits.increase_requests.list(
    status=["pending"], limit=50
)
for item in waiting:
    print(item.id, item.status)
```

The underlying call is `GET /v1/organizations/spend_limit_increase_requests`, which needs `read:spend_limits` and orders results from most recent to oldest. `status[]` also accepts `approved` and `denied`, and `actor_ids[]` filters by requester.

*A request I saw last week is gone from the list. Why?*
Check your filters, then check membership. The list leaves out any request whose requester no longer belongs to the organization.

*Where is the amount the member asked for?*
There is none. You choose the figure and send it as `amount` to `POST /v1/organizations/spend_limit_increase_requests/{id}/approve`, with `write:spend_limits`. That call writes a per-user spend limit for the requester and moves the pending request to `approved`.

*I approved at the wrong figure. Can I correct it?*
The request itself is finished, because `approved` is terminal. The limit can still change. Approval writes the same per-user row that `POST /v1/organizations/spend_limits` writes, and that endpoint is an upsert keyed on `(scope, period)`. Posting the right `amount` for the same user and period replaces the existing value in place. Amounts are strings in minor currency units, so $500.00 USD is `"50000"`.